A school librarian has a crowded list of add-on instructions in Claude and wants to clear out the ones left over from last term's reading program. These add-ons are skills: directories of instructions, scripts, and resources that Claude loads for specific tasks.

In claude.ai, she goes to her skills list at claude.ai/customize/skills/yours. In the Claude desktop app, she selects **Customize** in the sidebar, then **Skills**, or **Plugins** if the sidebar shows that instead. She opens the skill, opens the menu at the top of its page, selects **Remove** or **Delete**, whichever appears, and confirms in the dialog.

Some skills can't be removed: those that are part of an installed plugin, and those her organization requires or manages. Removing a skill she created or uploaded deletes it, for anyone she shared it with as well, so she selects **Download** from the same menu first if she wants a copy.